**I can see the isolation headers in my responses, yet SharedArrayBuffer is still unavailable in our Zoom web client. I've done this on other projects without trouble. What else could it be?**

The Zoom plugin's SharedArrayBuffer guide, in the anthropics/knowledge-work-plugins repository, says the cause is possibly Chrome older than version 92 or other browser limitations. It lists three fixes for a Zoom Meeting SDK Web app in this state.

Start by updating the browser to the latest version. Next, check incognito browsing, because some extensions can interfere. Last, verify that both headers are present: COOP (`Cross-Origin-Opener-Policy`) and COEP (`Cross-Origin-Embedder-Policy`). The guide's recommended setup sends the pair together, as `same-origin` and `require-corp` respectively.